Drawing a data-flow chart for a garden-landscaping design agent, a developer labels the conversation history "disappears when the job ends." Her reasoning is that the tools run on her own servers, so nothing should remain elsewhere.

The label is wrong for Claude Managed Agents (beta). Sessions are stateful resources, and their transcripts persist until you delete them. To remove a transcript, she has to delete it herself.

Managed Agents is also not eligible for Zero Data Retention (ZDR). One exception exists: self-hosted Managed Agents under Legacy ZDR. Both conditions are part of that exception, so self-hosting the sandbox does not qualify by itself.

Her chart needs a second box too. Conversation content and tool outputs that pass through her self-hosted worker process stay in her environment, where retaining, redacting or deleting them is her responsibility.